Intelligence and capability do not always come with the expertise that real work demands. Anthropic said in January 2026 that it kept running into this gap as it built and deployed agents. Its answer was to package domain expertise, meaning workflows, best practices, and scripts, into collections of files that an agent can access and apply, so that a capable generalist becomes a knowledgeable specialist. Anthropic named these packages Agent Skills.